Aisha is writing a small HTTP wrapper for her colleagues at an insurance software firm. It should fetch the revision history of a Claude Managed Agents agent on Amazon Bedrock, and she needs to decide which Anthropic-specific headers the wrapper exposes.

The beta List Agent Versions endpoint for Amazon Bedrock (`GET /anthropic/v1/agents/{agent_id}/versions`) accepts two, both optional. The `anthropic-version` header is a string. The `anthropic-beta` header is an array of AnthropicBeta values. Anthropic's example request sends both:

```bash
-H 'anthropic-version: 2026-10-21' \
-H 'anthropic-beta: managed-agents-2026-04-01'
```

Aisha models the first as a single string and the second as a list, and she uses `2026-10-21` and `managed-agents-2026-04-01` as her wrapper's starting values. These headers don't carry credentials; the example request authenticates separately through AWS SigV4 signing.